**Preparing a bucket for agent transcripts**

Writing, reading, listing and deleting are the permissions to grant before an S3 bucket or prefix can hold Claude Agent SDK session transcripts. In IAM terms these are `s3:PutObject`, `s3:GetObject`, `s3:ListBucket` and `s3:DeleteObject`, the set required by the TypeScript reference S3 `SessionStore` adapter. Old transcripts are yours to expire, and an S3 lifecycle policy is the suggested tool. Bear in mind that this adapter is example code and not a maintained production component.